Five user checkpoints divide the build of a Leveraged Buyout (LBO) model: Sources & Uses, Operating Model/Projections, Debt Schedule, Returns and Sensitivity Tables. The matters reviewed are, in order, the balanced table and its plug; the projected P&L with growth rates and margins; beginning/ending balances, interest and waterfall logic; the cash flow series with IRR/MOIC signs and ranges; and whether each sensitivity cell varies and the base case lands where expected. Sign-off is obtained at the first four before the next part is built. Claude receives this sequence from the lbo-model skill in the model-builder plugin of anthropics/financial-services.